# Claude Console or Admin API: the same storage tasks side by side

A Google Cloud Storage bucket for customer-owned storage, part of the Enterprise Frontier Safeguards beta, can be managed from two places. Anthropic's record of the bucket is a *storage destination* in the Claude Console and an *External Storage* in the Admin API.

| Task | Claude Console | Admin API (Python SDK) |
| --- | --- | --- |
| Check the setup | Click **Test setup** | `client.beta.organization.external_storage.activate(...)` |
| Delete the record | **Delete** in the row menu under **Storage destinations** | `client.beta.organization.external_storage.delete(...)` |
| When deletion works | The row shows **Needs setup** or **Ready** | No workspace has ever used it (`pending_configuration` or `available`) |

The first row is a single operation, because the **Test setup** button sends the activate request.

Deletion leaves the same things behind on both paths: the bucket and Anthropic's grants stay in your project. Anthropic removes an eligible External Storage at once:

```python
client = anthropic.Anthropic()

deleted = client.beta.organization.external_storage.delete(
    "estrg_01SDCCSbTxrXDpWc1phhtcfK"
)

print(f"id: {deleted.id}")
```

One job sends API users to the Console too. When either check reports that the bucket comes from an earlier setup template, the current Terraform file is downloaded there:

1. Add any new Anthropic accounts wherever you listed the existing ones.
2. Click **Finish setup**, enter the project's ID, and save the file over the old copy in your folder.
3. Run `terraform init` and your apply command with the same values. Answer `no` and contact your Anthropic account team if the plan fails or would destroy or replace anything.
4. After 10 minutes, click **Test setup** or send the activate request again.